Whether an artifact gets produced is the deciding question for a Claude Managed Agents (beta) session or scheduled run that touches outside systems. A run that only closes or escalates tickets is changing records, so it opens with `user.message`. One that builds a report and then emails it has an artifact, and sending the report does not change that. A run that files tickets and also builds a dataset follows the artifact as well. Both artifact cases use an outcome, the graded goal set by `user.define_outcome`.